# Code review: an MCP client cache

The language-neutral pseudocode below comes from a client for Model Context Protocol (MCP) version 2026-07-28. In MCP, `ttlMs` is the server's hint for how many milliseconds a result may be considered fresh.

```
on response(request, result):
    key = request.method
    ttl = result.ttlMs if present else 300000
    cache[key] = result
    every ttl milliseconds: refetch(request)
```

**The key is too coarse.** Two `resources/read` calls with different `uri` values collide here, as do two pages of a list with different `cursor` values. The key must combine the method with the parameters that affect the result, because a client MUST NOT serve a cached response to a request whose method or parameters differ.

**Everything is stored.** Retries under the multi round-trip requests mechanism carry `inputResponses` or `requestState`. Their results depend on inputs outside the cache key and MUST NOT be cached.

**The default is wrong.** When `ttlMs` is missing, which should happen only with older server versions, the client SHOULD assume `0` and fall back on its own caching heuristics or on notifications. A negative value is not handled at all here; it SHOULD be ignored and treated as `0`.

**The timer turns TTL into polling.** Clients SHOULD NOT use `ttlMs` as an interval for automatic background refetches. An implementation that polls anyway MUST apply jitter and backoff, and this one has neither.

**No arrival time is saved.** Record the local receipt time as `t_received`, then check on access:

```
now < t_received + ttlMs
```

While this holds, the entry is fresh. Afterwards it is stale, and the client SHOULD re-fetch at the next access.